Projects in Claude are persistent workspaces. A project groups conversations, holds reference files that a user uploads, and carries custom instructions that the user sets. RAG (retrieval-augmented generation) for projects is the way Claude searches those uploaded project files so that its responses are grounded and accurate. In a Claude Enterprise rollout, Projects count among the core features to introduce first.